Step 9 of the earnings-analysis skill's workflow (earnings-reviewer plugin, Anthropic's financial-services repository) updates the financial model. Estimates are revised for the remaining quarters of the current year, for the next year, and potentially for the year after. The template table lists revenue, EBITDA and EPS for each fiscal year, with the old estimate, new estimate, percent change and a brief reason. Its first block looks like this:

```
                        Old Est     New Est     Change      Reason
FY2024E Revenue         $XX.XB      $XX.XB      +X.X%      [Brief reason]
FY2024E EBITDA          $X.XB       $X.XB       +X.X%      [Brief reason]
FY2024E EPS             $X.XX       $X.XX       +X.X%      [Brief reason]
```